**What situations does the Zoom plugin's virtual-agent skill actually cover?**

The Zoom plugin is a partner-built Claude plugin in the anthropics/knowledge-work-plugins GitHub repository, made for planning, building and debugging Zoom integrations. Its virtual-agent skill has a file of high-level scenarios that describes five Zoom Virtual Agent cases:

1. Website campaign entry, where an embed snippet controls how the bot is first routed.
2. A native mobile wrapper for Android and iOS.
3. Bot-to-agent escalation, which moves a customer from the bot into live support.
4. URL navigation governance, which decides where links open.
5. A knowledge-base sync pipeline for documentation and external CMS content.

Each scenario is a short list of recommendations, two or three points long.